**`permission_policy` for MCP tools**

The `permission_policy` field sets the permission policy for MCP tool execution in the beta Claude Managed Agents API. Its value is one of three types: `BetaManagedAgentsAlwaysAllowPolicy`, `BetaManagedAgentsAlwaysAskPolicy` or `BetaManagedAgentsAutoPolicy`. The field appears on `BetaManagedAgentsMCPToolConfig`, the resolved configuration for a specific MCP tool, with the shape shown here.

```
permission_policy: BetaManagedAgentsAlwaysAllowPolicy
  or BetaManagedAgentsAlwaysAskPolicy
  or BetaManagedAgentsAutoPolicy
```